**Q: Is a local firewall on the machine enough to restrict outbound traffic for agent runs under Cyber Verification Program Red Team Access?**

Not on the machine where the agentic work runs. Under Red Team Access and Specialized Access in Anthropic's Cyber Verification Program, wherever the model performs offensive or agentic work, outbound traffic must be limited to an allow-list that is enforced off the host. That traffic must also be logged.

There is one exception. A workstation used only for interactive prompting may use an on-host allow-list, provided the agentic work itself runs in a sandbox that cannot change that list. If the agentic work is able to change the list, the exception does not apply.